**How many sessions and streams does a delegating agent need?**

One of each. A developer might plan a scheduler that opens a session per helper, routes tasks to them and merges several streams, but Claude Managed Agents (beta) makes that unnecessary. The lead agent receives tools for handing off work without the developer supplying them, and the timing of each hand-off is the lead agent's own decision. This arrangement is the multiagent session, and the lead agent in it is called the coordinator.